A scheduled deployment in Claude Managed Agents is, in the view of Anthropic's launch-your-agent skill for Claude Code, the right finale only when the agent's job actually repeats on a clock. The skill's examples are a weekly digest, a nightly sync and a market-hours poll. If the use case is on-demand or event-driven, the skill skips the deployment and closes with a launch script or webhook trigger instead.